# Placeholder Versus Production Formatting in a Pitch Deck Template

A pitch deck template arrives with placeholders: colored boxes and guidance text that mark where content belongs. The pitch-deck skill in the Pitch Agent plugin of Anthropic's financial-services GitHub repository separates that input formatting from the production formatting of the finished slide with one principle: "The placeholder tells you WHAT to create, not HOW to format it."

| Element | In the template (placeholder) | In the finished deck (production) |
|---|---|---|
| Instruction boxes | Guidance text on a colored background | Removed or reformatted |
| Data areas | "[Insert data here]" text | Actual data, cleanly formatted |
| Tables | A description of what the table should contain | An actual table object with rows and columns |
| Body text | Light text on a colored background | Dark text on a light background |

Two rows correspond to anti-patterns that the skill names as critical. For tables, the failure is imitating columns with pipe characters (`|`), tabs or spaces. According to the skill, those columns never line up properly, resist consistent formatting and look unprofessional, so the result does not count as a table.

For body text, the failure is inheriting placeholder contrast, which means entering the data while keeping a scheme such as white on yellow and leaving the slide hard to read. Placeholder colors are deliberately distinct because they signal "replace me." Claude is told to apply production formatting instead, typically dark text (#000000 or #333333) on white or light backgrounds for body content. Headers and accent areas may still use brand colors, so light text is not wrong everywhere. The warning sign is light or white text on bright colored backgrounds in body areas.